**My customer's bucket already encrypts by default, so I assumed any `PutObject` from the transcripts role goes through. Wrong?**

Yes, the policy is stricter than that. In the Amazon S3 Terraform setup file for a customer-held bucket with Enterprise Frontier Safeguards (EFS) on Claude Platform, the `TranscriptsWritesNamingTheKey` statement allows `s3:PutObject` under `transcripts/*` with these conditions:

```hcl
Condition = {
  StringEquals = {
    "aws:SourceIdentity"                             = "anthropic-efs-transcripts"
    "s3:x-amz-server-side-encryption"                = "aws:kms"
    "s3:x-amz-server-side-encryption-aws-kms-key-id" = aws_kms_key.retention.arn
  }
  Null = { "s3:if-none-match" = "false" }
}
```

A transcript write has to use the source identity `anthropic-efs-transcripts`, ask for SSE-KMS itself, and name the bucket's key by its full ARN. It must also carry `If-None-Match`, which makes S3 refuse a write onto a name that is already taken.